Agent Skills are modular capability packages that fit both single-agent and multi-agent architectures, as Anthropic's guide "Building effective AI agents" explains. In a single-agent system they extend the agent's baseline capabilities. In a multi-agent system, different agents can be configured with different skills according to their specialization: a financial analysis agent might use risk assessment skills while a customer support agent uses CRM integration skills. Skills can also be updated independently, without rewriting agent logic, and shared across multiple agents.